**One result per async call in each message**

With async tools on the Claude API, a `user` message holds at most one `tool_result` block for any given call. Late outputs are what a tool produces after the call was first answered with `"status": "running"`. When several of them are waiting for one call, the application merges them into a single block, separates text outputs with a line break, and uses the `status` of the newest output. The call's first running result stays out of this merging: a late output is never joined to it.